Reading PDF and Word files and turning them into markdown is a capability that can be added to Claude Code from the outside. The way to add it is to write a document conversion tool and expose it through a server that speaks the Model Context Protocol (MCP). Such a custom MCP server is not limited to document conversion, since the same approach can bring other entirely new abilities to Claude Code.